The IDC Quanta connector, which links Claude to IDC's research library, exposes 24 tools. Their names fall under four prefixes: `document-download`, `qda`, `search` and `techleader`. The `techleader` group is the largest with 12 tools, followed by `qda` with seven and `search` with four. The `document-download` prefix has a single tool, `document-download_search_download_document`.